A student working on a capstone video-chat project has added the Zoom Video SDK for Windows and asks where the very first object comes from, since everything he reads seems to assume he already holds one.

The answer sits at Level 0 of the SDK's hierarchy, as laid out in the Zoom plugin's Windows singleton-hierarchy guide in anthropics/knowledge-work-plugins. Level 0 is a global factory function, `CreateZoomVideoSDKObj()`, and it returns the root object as an `IZoomVideoSDK*`:

```cpp
IZoomVideoSDK* sdk = CreateZoomVideoSDKObj();
```

Every other object is reached by navigating from this pointer. The guide describes the hierarchy as 5 levels deep. Level 1 holds lifecycle methods and helpers such as `getVideoHelper()`, user objects appear at Level 3, and the deepest point, Level 5, is the callback you write to receive raw video frames.